Rotation of the Inference hooks signing secret (Claude Enterprise) is an immediate cutover. Clicking **Rotate secret** under **Request signing** moves signing to the new secret with no overlap period, and a request never carries signatures from both secrets. The switchover is not perfectly clean on the receiving end, though: for a brief time, requests signed with the previous secret can still arrive at your AI security server, the endpoint that verifies them and returns verdicts. The server must handle that.